A `renames` map in a Claude Code plugin marketplace tells Claude Code that a plugin has a new name. Version 2.1.193 (June 25, 2026) improved plugin auto-rename so that these maps were followed automatically. In following a `renames` map, Claude Code updates the user's settings so that they carry the plugin's new name.